**A logging wrapper that disabled resuming**

Tomasz maintains the shared API client for a logistics company. He wrapped every middleware in his own logging middleware, including the one that continues cut-off replies. Now the team's message threads, the beta helper that keeps a conversation on the server, stop early again, and their tool runners disregard the limit he set.

The wrapping is the cause. In the Anthropic TypeScript SDK, the beta `betaAutoResumeMiddleware` has to be added to the client's `middleware` array directly. When it sits inside another middleware, threads do not resume and tool runners, the loops started with `toolRunner()`, ignore its limits.

The correct setup imports it from the main package and places it straight in the array:

```ts
import Anthropic, { betaAutoResumeMiddleware } from '@anthropic-ai/sdk';

const client = new Anthropic({ middleware: [betaAutoResumeMiddleware({ maxResumes: 3 })] });
```

With this client, a turn that stops at `max_tokens`, the server timeout or `pause_turn` is resumed.